Consider a proxy that sits between an app and the Claude API and uses TLS 1.2 with no P-384 support. It has two fixes: add P-384, or enable TLS 1.3. Anthropic recommended TLS 1.3, which the Claude API will require in the future. The same choice applies to clients, although most of them need no change, and certificate pins also need checking. The cause was announced on December 18, 2026: certificates for claude.ai, the Claude Console, and the Claude API were moving to P-384 keys.